A real-time debate among the actual people who have done the work, and not just one summarized chat response, is what one Claude marketplace plugin says it delivers. By its own account, a request for advice, ideas or feedback returns three things argued out in that debate: constructive pushback, key context and relevant trade-offs. This claim comes from the listing for SuperMe on claude.com.